**The per-customer plus shared store pattern in Claude Managed Agents**

The per-customer plus shared store pattern is a common way to arrange memory in Claude Managed Agents (public beta). Each customer gets one memory store, a persistent set of files, attached with `read_write` access so the agent can record what it learns about that person. A second store holds brand-wide knowledge such as current promotions, sizing guidance and stock notes. That store is attached as `read_only` and shared by every session. The arrangement uses two of the eight stores that a session can attach.